Formatting issues and test case refactoring were handled automatically for Anthropic's Product Design team after it automated Pull Request comments through GitHub Actions, with Claude doing that work. When the team built new features, it also needed comprehensive tests for them, and Anthropic reported on July 24, 2025 that the team got those tests from Claude Code, its agentic coding tool.